**Q: New to MCP here. I just want Claude to have everything my calendar server offers. Do I have to list each tool by name?**

You don't need to name any tools. With the MCP connector, the beta Messages API feature that connects Claude to remote Model Context Protocol (MCP) servers, you add a toolset to the request's `tools` array. Its two required fields are enough:

```json
{
  "type": "mcp_toolset",
  "mcp_server_name": "google-calendar-mcp"
}
```

`mcp_server_name` has to match the `name` you gave the server in the `mcp_servers` array. With the optional `default_config` and `configs` objects left out, the system defaults apply. Those are `enabled: true` and `defer_loading: false`, so all of the server's tools are on and none has its description deferred.